`str_replace` carries old text and the new text that replaces it, while `insert` adds text at a specific line number. Both are editing commands of the Claude API text editor tool, and a model such as claude-opus-5-6 might use them after examining a file or directory. This request adds a missing colon:

```json
{
  "type": "tool_use",
  "id": "toolu_01A09q90qw90lq917835lq9",
  "name": "str_replace_based_edit_tool",
  "input": {
    "command": "str_replace",
    "path": "primes.py",
    "old_str": "for num in range(2, limit + 1)",
    "new_str": "for num in range(2, limit + 1):"
  }
}
```